The judge verdict in the end-to-end evaluation of the Claude Cookbook guide "Retrieval augmented generation" (July 2, 2024) is a block of XML. The judge is a model that compares a RAG system's Generated Answer with a reference Correct Answer, and Claude 3.5 Sonnet filled that role in the recorded run. An outer `<content>` element holds the reasoning in `<explanation>`, followed by the decision in `<is_correct>`:

```xml
<content><explanation>...</explanation><is_correct>true</is_correct></content>
```